**Checking finances from inside a Claude conversation**

Marta runs finance at a furniture manufacturer. She spends much of her day drafting board notes in Claude, and she keeps switching windows to look up how much cash the company holds or what it owes. Her company keeps that data in Embat, a treasury management system, and she wonders whether she can ask those questions where she already works.

The Claude marketplace lists a plugin named Embat at claude.com/marketplace/plugins/embat. Its one-line description reads "Ask Embat about cash, debt, payments, and accounting". To use it, Marta opens that marketplace page and selects "Add to Claude", which opens in a new tab. According to the listing, she can then put questions about cash, debt, payments, and accounting to Embat from within Claude, and the answers use her real numbers from Embat.